**What if someone typos the connection ID in a revoke request? Will I notice?**

Possibly not from the response alone. For Linked billing (Claude Platform OAuth, a beta service), `https://auth.claude.com/v1/oauth/revoke` returns `revoked_connection_ids`, the list of connections that the request ended. An empty list means it found nothing to end, which usually happens either because the connection had already ended or because the ID was unknown.

This behavior makes it safe to repeat a request that sends `connection_id`, but it also means a wrong ID can look the same as a completed unlink. To be sure, check the customer's status: call `GET /v1/user_profiles/{id}` with your client ID in `oauth_app_id` and the `user-profiles-search-2026-08-30` beta header, and read `connection_status.type`. A value of `connected` means a connection to your app is still active.